**Open-source legal plugins repository**

The open-source legal plugins repository is the GitHub repository where Anthropic publishes its legal plugins for Claude. The plugins published there are the ones covered in Anthropic's guide "Claude for the legal industry," which lists the repository among its resources alongside the legal tutorials on Claude.com and the Claude skills catalog.